A freelance developer has compiled a meeting bot on a fresh Ubuntu server and copied the vendor's library into place. Before the first launch, she checks whether the library folder needs anything beyond the file she unpacked from the tarball.

It does. The runtime setup in the Zoom Video SDK for Linux guide, from the partner-built Zoom plugin in anthropics/knowledge-work-plugins, lists a versioned symlink for the main SDK library among its required symlinks. A symlink is a second filename that points to an existing file. Here the file `libvideosdk.so` must also be reachable under the name `libvideosdk.so.1`, inside the `lib/zoom_video_sdk` directory:

```bash
cd lib/zoom_video_sdk
ln -sf libvideosdk.so libvideosdk.so.1
```

The real library comes first in the command and the new versioned name second. The guide attaches no condition to this link, unlike the Qt5 links, which apply only when the bundled Qt is used.